A bowling alley's league software lets Claude call a function that records match results. The function needs its arguments in one exact shape, so the Java developer has padded the prompt with reminders about field names and written a repair routine for JSON that doesn't fit.

Tool use on the Claude API is the feature in which a developer describes tools with JSON schemas and the model outputs instructions, with parameters, for calling them. It supports a "strict" mode aimed at this need. Strict mode makes the model's JSON output follow the JSON schema provided in the input parameters. The required shape then lives in the schema for the results tool, with its team names and scores, and not in prompt reminders. In the Anthropic Java SDK, the tool's parameters can come from the fields of a Java class.